**Q: If I apply `as-tool-diagnostics.diff` to the single-agent-loop-kit support-desk example and run offline, the device tasks will still take the old route, won't they?**

Yes, they will. The offline stand-in in the support-desk example of anthropics/single-agent-loop-kit has router rules that only know `delegate`, so it cannot reach the new `diagnostics` tool. With `as-tool-diagnostics.diff` applied, an offline run still sends the device tasks down the old route. In the recorded as-tool run, the new tool path was covered offline only by the five unit tests included in the diff. It first met a model in the paid run, which was made on 2026-10-09 with `KIT_MODEL=claude-opus-5`.